Nadia's tutoring app keeps several change subscriptions open with one Model Context Protocol (MCP) server. When a message arrives she needs to know which subscription it belongs to. She looks for a top-level `id`, finds none, and starts guessing from the method name.

The label exists one level down. In MCP 2026-07-28, a JSON-RPC notification is a message that expects no response, and its type has no `id` field. The ID of a `subscriptions/listen` subscription travels in the notification's `params._meta`, under the key `io.modelcontextprotocol/subscriptionId`:

```json
{
  "jsonrpc": "2.0",
  "method": "notifications/prompts/list_changed",
  "params": {
    "_meta": {
      "io.modelcontextprotocol/subscriptionId": "listen-1"
    }
  }
}
```

Here the subscription is `listen-1`, and the message says that the server's prompt list has changed. Nadia reads that key and routes each notification to the handler registered for the ID.